OpenTelemetry tracing on the Claude Platform reached general availability, according to an announcement in Anthropic's claude.com changelog titled "OpenTelemetry for the Claude Platform is generally available." Anthropic stated that the release covers the Claude Platform and named two offerings that it includes: Claude Platform on AWS and Claude Models on Google Cloud (Anthropic managed). Tracing here means recording Claude requests so they can be followed in an observability tool.